**Q: Using the SDK with Claude Code. How do I tell programmatically whether a model supports effort levels?**

Read the SDK model info. Claude Code 2.1.49 added three fields to it so that consumers can discover model capabilities:

```
supportsEffort
supportedEffortLevels
supportsAdaptiveThinking
```

Two of the fields, `supportsEffort` and `supportedEffortLevels`, concern effort, and `supportsAdaptiveThinking` concerns adaptive thinking. An SDK consumer on version 2.1.49 or later can check these fields in the model info to discover a model's capabilities, for example before offering an effort setting to its users.